**`action: "list"` and `scope` on the `Artifact` tool**

Passing `action: "list"` to the TypeScript Agent SDK's `Artifact` tool enumerates the user's published artifacts, the hosted pages created from `.html` or `.md` files. Only `limit` and `scope` may accompany this action. `scope` accepts three values: `"mine"`, the default, lists artifacts the user owns; `"shared"` lists artifacts other people shared with the user; and `"all"` lists both groups.

```json
{ "action": "list", "scope": "shared" }
```

In Agent SDK sessions the `Artifact` tool is off by default, although its types are exported.